**The asset field**

`asset` is the entry in `project.json`, the configuration file of Anthropic's Clinical Trial Forecast skill, that describes the drug under test. It carries `name`, `code` (a sponsor code, or ""), `developer`, `modality` and `stage`, for example "phase 3". It also has a `public` flag. That flag is true for a drug named in a public registry record, which is the usual case, and Claude sets it false only if the person asks for the drug to be kept confidential.